**Should I copy all the private IP ranges into `clusterCIDRs` so that agents can't hit our internal network?**

There's no need. The `cma-sandboxes` Helm chart, which runs per-session pods for self-hosted Claude Managed Agents (beta), already blocks sandboxes from the private address ranges. `egress.clusterCIDRs` is for the rest: other addresses of yours that sandboxes must not reach. A typical entry is the cluster's Kubernetes API endpoint:

```yaml
egress:
  clusterCIDRs:
    - 203.0.113.10/32     # your cluster's Kubernetes API endpoint
```

Swap in your real endpoint address. Then add any further addresses of yours that fall outside the private ranges and should stay off limits to sandboxes.